For a local meetup, a hobbyist is preparing slides about his board-game rules bot. The bot tells Claude Opus 5 partway through a chat that the players have added an expansion, without rewriting the opening instructions. He wants one accurate slide of reference facts about the technique.

The technique is mid-conversation system messages: a message with `role` `"system"` appended to `messages` in the Messages API at the point where the instruction starts to apply. The top-level `system` field stays untouched, so the cached start of the prompt is still read from cache.

The data handling part of the slide needs two lines. Under HIPAA, the status is eligible. Under zero data retention (ZDR), the status is also eligible, but restrictions apply to Covered Models. A slide that says only "ZDR eligible" drops that condition. Both statuses apply to `/v1/messages` requests with `role: "system"` messages.